The best budget analyst at a manufacturer is retiring, and her way of closing the month lives mostly in her head. Anthropic's guide "Deploying Claude across your organization" says that skills built in Claude Cowork get tribal knowledge encoded and reused "rather than walking out the door when someone leaves." The pattern it describes for Months 4-6 is "bottom-up discovery, top-down scale." Teams experiment and find what works for their function, and what works is then provisioned org-wide through admin-managed plugin marketplaces. In the guide's example, the finance plugin that one team built becomes the plugin that the whole finance organization runs, with version control and the ability to push improvements to everyone at once.